A QA tester turned on Chrome by default in Claude Code. Yet when she starts a session on her office PC from the Claude app on her phone, Claude begins without the browser.

The Remote Control server (`claude remote-control`, on Pro, Max, Ultra, Team, and Enterprise plans) behaves this way unless told otherwise. Without a Chrome flag, the session it pre-creates and any session she starts from claude.ai/code or the Claude app begin with Chrome off, even when Chrome is enabled by default. A session the server starts for one of her project threads follows that default setting instead, except in `bypassPermissions` mode.

With Claude Code v2.1.273 or later she can run:

```bash
claude remote-control --chrome
```

This turns Chrome integration on in the sessions the server creates, so Claude can use Chrome on her PC while she works elsewhere. `--no-chrome` turns it off.